One number sits in the planning document of a hotel concierge chatbot: the projected cost per conversation for a top Claude tier at low effort. It lands above the next tier down at medium effort, and the developer reads it as proof that the tier is too expensive.

A lone point estimate cannot establish that. In measured model × effort cost searches, projections have erred by about 2× on the optimistic side and by 2.8× on the pessimistic side. Her figure could be far from what an eval run on the Claude API would bill.

The cost-plausibility screen, which decides whether a tier stays in the search grid, therefore tests the documented error band. If any projection inside that band comes in under the next tier's medium-effort cell, the tier stays. Even when none does, exclusion also requires that no token-economy evidence suggests the tier closes the gap.